# Decision guide: planning organization webhook endpoints in the Claude API

An organization webhook endpoint is a URL that receives event deliveries from Anthropic. Four questions settle the plan before you call `POST /v1/organizations/webhooks`.

**Can your organization use the feature?** It is a beta that needs the header `anthropic-beta: webhooks-2026-10-07`, and Anthropic turns it on for each organization. If your organization has HIPAA readiness enabled, it is not available.

**Who owns the endpoint?** The organization does. This kind of endpoint is not part of an individual workspace, so plan the set of endpoints for the organization as a whole.

**Which events do you want?** Pick at least one of the seven values that `enabled_events` accepts:

- For external key events, choose `external_key.failed` and `external_key.recovered`.
- For external storage events, choose `external_storage.failed` and `external_storage.recovered`.
- For user profile events, choose from `user_profile.enforcement_action_opened`, `user_profile.enforcement_action_resolved` and `user_profile.program_status_updated`.

**One endpoint or several?** Each endpoint pairs one HTTPS `url` with its own event list. A single receiving service can take several event types on one endpoint, while separate services each need an endpoint of their own. The ceiling is 32 per organization, and disabling an endpoint does not free a slot, because disabled endpoints count along with enabled ones.

The body below combines key and storage failures on one endpoint. `enabled_events` and `url` are required, while `name` (a short label) and `description` (notes) are optional.

```json
{
  "enabled_events": ["external_key.failed", "external_storage.failed"],
  "url": "https://example.com/anthropic-webhooks",
  "name": "Failures",
  "description": "Key and storage failure events"
}
```